**Questions and answers: working with video through the TwelveLabs plugin**

*Is there a plugin in the Claude plugin marketplace for searching videos?*
Yes. The TwelveLabs plugin names search as one of its three video tasks. The other two tasks in its listing are indexing videos and analyzing them.

*Whose technology does the plugin use for those tasks?*
It uses the multimodal AI platform of TwelveLabs. "Multimodal" is the listing's term for the platform, and it refers to AI that handles more than one type of data. The plugin itself is presented as an integration, meaning a connection to that platform.

*How does the listing sum up the plugin?*
The description runs to two short statements: "TwelveLabs video AI integration. Index, search, and analyze videos using TwelveLabs' multimodal AI platform."

*Has Anthropic verified it?*
It has. The TwelveLabs entry is marked "Anthropic verified" in the marketplace.

*What kind of content is it meant for?*
Video is the content type that the listing names, both in the phrase "video AI integration" and as the object of all three verbs: index, search and analyze.

*Where is the listing?*
The plugin's page on claude.com is https://claude.com/marketplace/plugins/twelvelabs, under the name TwelveLabs.